**Q: Which model IDs can do computer use at all? Any Haiku?**

Yes, two Haiku models. These Claude models support the computer use tool in some version:

- Fable: `claude-fable-5-2`, `claude-fable-5-1`, `claude-fable-5`
- Mythos: `claude-mythos-5-2`, `claude-mythos-5-1`, `claude-mythos-5`
- Opus: `claude-opus-5-6`, `claude-opus-5-5`, `claude-opus-5`, `claude-opus-4-8`, `claude-opus-4-7`, `claude-opus-4-6`, `claude-opus-4-5-20251101`
- Sonnet: `claude-sonnet-5-6`, `claude-sonnet-5-5`, `claude-sonnet-5`, `claude-sonnet-4-6`
- Haiku: `claude-haiku-5-5`, `claude-haiku-4-5-20251001`

Being on this list doesn't mean a model takes every version of the tool. Claude Opus 5.5 on the Claude API accepts only `computer_toolset_20260801` and returns a 400 error for earlier versions. Claude Opus 4.7, Claude Opus 4.6, Claude Sonnet 4.6 and Claude Opus 4.5 work only with `computer_20251124`, which requires a beta header.